**Q: How do I get typed access to the init system message in the Python Agent SDK? I want the model and MCP server list.**

Cast its payload to `SystemInitData`, a TypedDict that version 0.2.166 of the Claude Agent SDK for Python introduced for the init system message:

```python
init = cast(SystemInitData, msg.data)
model = init["model"]
servers = init["mcp_servers"]
```

Here `msg` is the init system message. `capabilities` is another of the typed fields. The same release added the nested types `SystemInitMcpServer`, `SystemInitPlugin` and `SystemInitPluginError`, along with two literals, `FastModeState` and `FastModeDisabledReason`. Together they made the init payload fully typed.